**Reference table: Legacy ZDR and HIPAA readiness by Claude platform**

Two data handling arrangements are compared below. Legacy zero data retention (Legacy ZDR) means that prompts and responses are not stored at rest after the API responds, except where needed to comply with law or combat misuse. HIPAA readiness is the arrangement for organizations that handle protected health information. Anthropic is the data processor on all four platforms.

| Platform | Legacy ZDR | HIPAA readiness |
|---|---|---|
| Claude API (`api.anthropic.com`) | Messages and Token Counting APIs, eligible features only | Features listed as eligible in the feature eligibility table |
| Claude Platform on AWS | Available on request | Eligible features that the platform supports |
| Claude Models on Google Cloud (Anthropic managed) | Available on request | Eligible features that the platform supports |
| Claude in Microsoft Foundry | Eligible customers, on request, subject to Anthropic's approval | Eligible service when you meet the HIPAA readiness requirements for Microsoft Foundry |

Claude Platform on AWS and Claude Models on Google Cloud (Anthropic managed) follow the same data retention policy as the first-party Claude API. For HIPAA readiness on either one, a feature has to be eligible and also supported by that platform.

Foundry carries a condition in both columns, so a request for Legacy ZDR there still awaits Anthropic's approval.

Amazon Bedrock and Claude Models on Google Cloud (Google managed) are absent because the cloud provider is the data processor there. Consult those platforms' own retention and compliance documentation.

For the latest on ZDR eligibility, check your contract terms or ask your Anthropic account representative. The Anthropic Trust Center (https://trust.anthropic.com/resources) hosts the full HIPAA Implementation Guide, covering Claude Enterprise and configuration requirements.